Registering interest in Anthropic's training for engineers who deploy Claude goes through one of two contacts. A customer speaks to its Anthropic account team, while a partner goes to its partner manager. For now a select group of customers and partners has early access, with expansion expected by Anthropic to meet demand. This applies to the Frontier Deployed Engineer (FDE) Residency in Claude Frontier Academy.